**Four misconceptions about GitHub Actions and Claude Workload Identity Federation**

Workload Identity Federation (WIF) turns a GitHub-signed identity token into a short-lived Anthropic access token for the Claude API. These mistaken beliefs can get in the way of setting it up.

**"Someone has to update the keys whenever GitHub rotates them."** Register the federation issuer with `"issuer_url": "https://token.actions.githubusercontent.com"` and `"jwks": {"type": "discovery"}`. GitHub publishes its OIDC discovery document and its JWKS (key set) openly, so discovery mode applies, and Anthropic picks up rotated keys automatically.

**"The Admin API takes different settings from the Console."** The issuer and rule values are identical on both routes. What you type into the Claude Console wizard is what you send to the Admin API.

**"The token can only be fetched with curl."** JavaScript works as well. The `actions/github-script` action exposes the same capability through `core.getIDToken(audience)`, in a job with the `id-token: write` permission:

```yaml
- name: Fetch GitHub OIDC token
  uses: actions/github-script@v8
  with:
    script: |
      const fs = require('fs');
      const token = await core.getIDToken('https://api.anthropic.com');
      fs.writeFileSync('/tmp/gha-jwt', token);
```

**"A wildcard subject is a sensible default."** A federation rule decides which runs can authenticate, and it should be as specific as the workload allows. The `subject_prefix` value `repo:your-org/your-repo:*` is reserved for one situation: a single rule that has to match several event types from the same repository. Those events end their `sub` claim differently, with `ref:...`, `environment:...` or `pull_request`. When you do loosen the prefix, add a `claims.ref` constraint alongside it.